**Getting less thinking from models that always allow it**

Someone who wants Opus 5.5 or later, Sonnet 5.5 or later, Haiku 5.5, or a Fable model to think less in Claude Code has to adjust the effort level, for example with `/effort`. Disabling extended thinking (the reasoning produced ahead of a response) is not possible on these models. Both places where the switch normally lives, the per-session toggle and the row in `/config`, display the notice `Thinking can't be turned off` instead.